Reading through the IAM definitions for an Enterprise Frontier Safeguards (EFS) customer-held Amazon S3 bucket shows a repeated shape in the ingest, read, maintenance, media-erasure and verify roles: two trust statements and a single inline policy. The trust statement that permits `sts:AssumeRole` has the Sid `AnthropicRolesAssumeWithExternalIdAndPurpose`, and the one that permits `sts:SetSourceIdentity` has the Sid `AnthropicRolesNameTheirPurpose`. Anthropic's CloudFormation template names the inline policy after the job, which gives `anthropic-ingest`, `anthropic-read`, `anthropic-maintenance`, `anthropic-media-erasure` and `anthropic-verify`.